# Design note: what a Claude Code session can draw on beyond its own folder

**Context.** Our application lives in one repository and our shared tooling in another. We want Claude Code sessions in the application to pick up plugin configuration from the tooling repository and to use connectors set up on claude.ai. This note lists the releases the design depends on.

**Plugin configuration.** We start sessions with the `--add-dir` flag, which adds a directory to the session. Claude Code 2.1.45 (February 17, 2026) added support for reading two keys from such directories, `enabledPlugins` and `extraKnownMarketplaces`. We therefore keep both keys in the tooling repository and avoid copying them into the application.

**Connectors.** MCP is the open standard for connecting tools to Claude. Support for using claude.ai MCP connectors inside Claude Code came with 2.1.46 (February 18, 2026). A later release, 2.1.63 (February 28, 2026), added `ENABLE_CLAUDEAI_MCP_SERVERS=false` as an opt-out from making claude.ai MCP servers available.

**Sign-in.** Our onboarding instructions use the three CLI subcommands introduced in 2.1.41 (February 13, 2026):

```bash
claude auth login
claude auth status
claude auth logout
```

**Visibility.** Developers sometimes add a directory mid-session with the `/add-dir` command. Version 2.1.47 (February 18, 2026) exposed those directories to external scripts through `added_dirs`, a field in the `workspace` section of the statusline JSON. We plan to read it in our statusline script.

**Decision.** The minimum version for this setup is 2.1.47, or 2.1.63 for anyone who wants the connector opt-out. Developers confirm theirs with `claude --version`.